**Q: Am I right that typing @claude in a comment is the only thing that starts the interactive side of Claude Code Action?**

That is only one of three triggers. Claude Code Action's Interactive Mode, also known as tag mode, activates on an `@claude` mention in a comment, on an issue being assigned to the claude user, or on a label being applied. One condition holds for all three: the workflow must not supply an explicit `prompt` input. When a `prompt` is provided, the action runs in Automation Mode (agent mode) instead. These triggers are listed in the experimental features documentation of anthropics/claude-code-action, which treats such features as unstable and not supported for production use.